**The `Streaming` suffix**

`Streaming` at the end of a method name identifies a streaming method in the Anthropic C# SDK for the Claude API, as in `CreateStreaming`. Every streaming method carries the suffix, including one that has no non-streaming variant. Such a method returns a stream of response chunks, and each chunk can be handled the moment it arrives, with no wait for the complete response. These methods generally correspond to SSE (server-sent events) or JSONL responses.